**No SDK in our automation tool, just a generic HTTP step. What exactly does the Claude Enterprise sign-out request look like?**

It is a `POST` with no body. The member's ID goes in the path, and a beta header is mandatory because this Admin API endpoint is in beta:

```http
POST https://api.anthropic.com/v1/organizations/users/{user_id}/sign_out
anthropic-beta: admin-user-sign-out-2026-10-08
```

Also send the `anthropic-version` header and authenticate with an Enterprise Admin API key that has `write:members`. If the beta header is missing, the response is a 400 whose message names the value to send.

The same raw request is the fallback when an installed SDK or `ant` CLI version doesn't have the endpoint. Versions that do have it add the beta header for you.